A logistics company calls Claude Sonnet 5.6 through the Amazon Bedrock InvokeModel API to answer dispatchers' questions. A developer copied a recipe for lowering Claude's effort mid-chat from a Claude API project, and that recipe turns the option on with a header.

The feature is per-message effort, a beta that sets a new effort level through an empty system message. On the InvokeModel API (`bedrock-runtime`), the beta value belongs in the request body instead of a header. It goes in the `anthropic_beta` array:

```json
"anthropic_beta": ["mid-conversation-output-config-2026-07-01"]
```

The message added to `messages` is the usual one:

```json
{"role": "system", "content": [], "output_config": {"effort": "low"}}
```

On `bedrock-runtime`, the supported models are Claude Fable 5.2, Claude Mythos 5.2, Claude Fable 5.1, Claude Opus 5.6, Claude Opus 5.5 and Claude Sonnet 5.6.